# Decision guide: legal research during a DSAR with the dsar-response skill

The `dsar-response` skill (plugin `privacy-legal`, repository anthropics/claude-for-legal) drafts answers to Data Subject Access Requests. Three decision points shape its research.

**Is everyone in the configured jurisdiction?** The skill assumes the jurisdictional scope set in the user's configuration. Privacy rules, response deadlines and lawful bases differ materially among GDPR, state consumer privacy laws and sectoral regimes. When the data subject, the processing activity or the controller sits in a different jurisdiction than configured, the skill warns that its analysis may not apply as written.

**Is the rule confirmed?** For every right invoked, Claude is to name the applicable law (GDPR, UK GDPR, CCPA/CPRA, other US state privacy laws or sectoral regimes) and cite the controlling article or section with its scope, carve-outs and effective dates. Dates matter because these rights are amended often, with new state laws each legislative session. If the rule is unconfirmed, the instruction is to flag the uncertainty and escalate for attorney verification.

**Did the research tool return enough?** If the configured legal research tool yields few or no results on rights, exemptions or deadlines, the "No silent supplement" rule applies. Claude is told to report what was found, stop, and offer four options:

1. Broaden the search query.
2. Try a different research tool.
3. Search the web, with results tagged `[web search — verify]` and checked against a primary source before anyone relies on them.
4. Flag as unverified and stop.

Filling the gap from web search or model knowledge without asking is ruled out, and a lawyer decides whether lower-confidence material is acceptable. Whichever route is chosen, origin tags stay attached: tool results keep `[Westlaw]`, `[issuing authority site]` or the MCP tool name, and user-supplied citations keep `[user provided]`.